Can a stack of photos be captioned by Claude in bulk, with tools defined and caching in use? Yes. Vision, tools and caching all work in asynchronous bulk processing on Claude Platform, along with most of what the Messages API offers. The exceptions are async tools (the wait tool, or `status` on a `tool_result`) and the settings `stream`, `speed`, `fallbacks` and `max_tokens: 0`. A request free of those can go through the Message Batches API at `POST /v1/messages/batches`.